# Review comments: "Upgrade Claude API dependencies" (Python service)

The pull request moves a service to the Claude Python SDK 2.0.0. The service calls the Messages API on the first-party Claude API and runs a nightly spending report.

**On the version bump.** This upgrade changes more than the package. Python SDK 2.0.0 sends API version `2026-10-21` by default, a version Anthropic released on October 21, 2026. Please go through "Migrating to API version 2026-10-21" and note in the description what applies to us. Our deploy scripts use the `ant` CLI, and its 2.0.0 release has the same default. The TypeScript frontend team will meet it at TypeScript SDK 1.0.0.

**On test coverage.** The description says we only need to check API version differences. That is too narrow: the new SDK and CLI releases contain breaking changes of their own that do not depend on the API version. Review those separately.

**On the license inventory.** Our third-party list records this SDK under the MIT License. The new SDK and CLI versions are licensed under Apache 2.0, so update the entry in this pull request.

**On the 32 MB size guard.** We reject any request body over 32 MB before sending it. That figure is out of date for us. On October 28, 2026, the maximum request size for the Messages API and the Token Counting API rose to 128 MB on the first-party Claude API. Raise the guard on both call paths.

**On the nightly report.** It calls the Usage and Cost API, which has been a legacy API since October 29, 2026. This does not block the merge, since the API remains supported. Open a follow-up ticket pointing to the "Migrate from the Usage and Cost API" guide.